# Troubleshooting: the Claude Tag console won't take my token endpoint

**Symptom.** You are connecting an OAuth 2.0 authorization server for Claude Tag federated agent access, and you suspect the address in **Token endpoint** is the obstacle. Compare it with each requirement below.

**The host is of a refused kind.** The endpoint has to be reachable from the internet over HTTPS, at an address with a domain name. IP addresses, private-network names, Anthropic-owned hosts, and cloud token-exchange hosts are all refused. A valid example is `https://auth.example.com/oauth2/token`.

**The address has extra parts.** Remove any of these:

| Problem | Example that breaks the rule |
| :- | :- |
| Port number | `https://auth.example.com:8443/oauth2/token` |
| Query | `https://auth.example.com/oauth2/token?env=prod` |
| Fragment | `https://auth.example.com/oauth2/token#v1` |
| Sign-in details | `https://user:pass@auth.example.com/oauth2/token` |

Port `:443` is a special case, since the console drops it. A path is permitted as long as it contains no spaces or special characters, and the whole address can be at most 256 characters long.

**The endpoint isn't separated from your APIs.** One of two arrangements must hold. Either the token endpoint sits on a different host from the APIs Claude will call with the returned token, as with `auth.example.com` and `api.example.com`, or its address has a folder of its own, as `/oauth2` is in the example above.

**The organization has used its gateway allowance.** Up to 5 gateways can be registered per organization, and an authorization server occupies one slot through its audience address. The audience address is the **Issuer URL** value, or the token endpoint if you left **Issuer URL** empty. Count existing gateways and authorization servers together when you check this.